An operations clerk at a brokerage keeps a spreadsheet of holdings with two empty columns for security codes, one headed CUSIP and the other ISIN. He asks a colleague whether the S&P Global data plugin that their team added to Claude has anything for either column.

It has a tool named for each. S&P - Deterministic Retrieval, built by Kensho and listed in the Claude marketplace, includes two security-identifier tools:

```
get_cusip_from_identifiers
get_isin_from_identifiers
```

The first carries CUSIP in its name and the second carries ISIN, so the clerk's two columns correspond to two separate tools. Both are among the plugin's 22 tools, and the listing says that the plugin works through defined parameters and structured queries and returns cited results.